Reusing infrastructure code is second nature at a weather alert service. Asked to give Claude Platform's safety data a new Amazon S3 home, an engineer intends to edit the current CloudFormation stack's bucket value and redeploy.

With customer-owned storage for Enterprise Frontier Safeguards (EFS), which is in beta, that edit causes harm. Updating the existing stack to point at a new bucket makes Anthropic lose access to the old bucket while it still holds the organization's data.

The engineer creates the replacement bucket with a stack of its own and leaves the existing stack as it is. A Terraform user puts the new bucket in a folder of its own. Once the new bucket is created and connected, each workspace can be switched to it. On Claude Platform on AWS, the Anthropic account team is asked before any bucket change.